Since LLMs such as Claude count in tokens instead of words, the unit used in a length instruction matters. A developer who wants brief product descriptions from the Claude API could write "use exactly 40 words" or "answer in 2 sentences". The second wording is the more effective strategy. Instructions of that kind, sentence count limits and paragraph count limits, are the ones to prefer over word-based limits.